SemVer (semantic versioning) is the convention that the Anthropic Ruby SDK package, the `anthropic` gem, follows for its releases. The package spells out how its type definitions fit in. The `*.rbi` and `*.rbs` files are non-runtime definitions, and the SDK considers improvements to them to be non-breaking changes.